Marcus builds internal tools for a publishing house, and his editors want each job in their Claude API environment tagged with extra descriptive details. He needs a way to change the labels attached to a job that already exists.

The beta Environments API calls these jobs work items, and the descriptive data attached to one is its metadata. Changing it is the job of the Update Work Item endpoint:

```
POST /v1/environments/{environment_id}/work/{work_id}
```

The update applies merge semantics to the work item's metadata, meaning the metadata Marcus sends is merged with what the item already has. He should watch the method, because the same path serves two purposes: a GET on it is Get Work Item, which retrieves details, while a POST is the update. The path also differs from Update Environment, `POST /v1/environments/{environment_id}`, which changes an environment's configuration.